**`/status` confirms that a managed sandboxing policy loaded**

`/status`, typed at the Claude Code prompt, shows a `Setting sources` line that tells an administrator whether a managed Bash sandboxing policy has loaded on that computer.

```
/status
```

When the policy has loaded, that line lists `Enterprise managed settings`. This is the first check on a test computer after delivering a policy that requires Bash sandboxing, the feature in which the operating system limits where Claude's shell commands can write and which websites and servers they can reach.